An API key that lands in a Claude Managed Agents (beta) session's event history stays there. Pasting the key into text for the agent has this result, so the shortcut should never be used when a vault credential or a custom tool seems inconvenient to set up. Both text channels carry the problem: the system prompt and user messages.